**How to set a Slack channel's default model in Claude Tag**

A channel's default model is the Claude model that new Claude Tag threads in that Slack channel start on. Claude Tag is available on Team and Enterprise plans.

1. Ask for the channel, not just the thread. A request that covers only the thread leaves the channel unchanged.

```text
@Claude use Sonnet for this thread, and make it the default model for this channel.
```

2. Decide whether to name a version or a family. "Sonnet" in the request above is a family. A default set to a family keeps following it: once your organization gets a newer model in that family, new threads begin on the newer model, and nobody has to edit the setting.

3. Expect existing threads to move. A thread that is already underway changes to the channel's new default at the next message anyone posts in it. The exception is a thread where someone has already had Claude switch models.

4. Check whether Claude declined. When an Owner or a Claude Tag admin has set **Channel member edits** to **Block** for the channel, Claude won't set the channel default. You can still ask for the thread alone.

The same default can be set in Claude Tag admin settings, where the reach depends on the role. An Owner can set it for the whole organization, for one workspace, or for one channel. A Claude Tag admin can set it for a workspace or a channel.